The client ID and the client secret of an OAuth app are written in different places when you store an `mcp_oauth` credential for an MCP (Model Context Protocol) server in a Claude Managed Agents (beta) vault. `client_id` is a direct key of the `refresh` block within `auth`. The secret is wrapped in its own PHP array, next to the type `client_secret_post`, and that array is assigned within `refresh` to `token_endpoint_auth`.

```php
$auth['refresh']['client_id'] = '1234567890.0987654321';
$auth['refresh']['token_endpoint_auth'] = [
    'type' => 'client_secret_post',
    'client_secret' => 'abc123...',
];
```